Turning a work item into a merge request in minutes, getting inline code reviews at scale, and diagnosing and fixing a failed pipeline are three tasks that a Claude Marketplace listing offers as AI-assisted. They illustrate a wider claim of AI help over the entire software development lifecycle (SDLC), beginning at planning and ending at deployment. The listing making these claims is the one for GitLab.